Reading documents from Downloads, Documents or Dropbox calls for a user-scoped install of litigation-legal, a plugin in Anthropic's claude-for-legal repository, because a project-scoped install can read only files in the current directory. Setup therefore gives a one-time heads-up when it is run inside a project, and says nothing when run from the home directory. The user then picks between pausing to reinstall (see QUICKSTART.md) and continuing while moving files into the folder. The `/cold-start-interview` skill calls this its install scope check.